**My prompt edit was meant to cut duplicate lookups, and our Claude bill went down. That proves it worked, right?**

A lower bill alone does not prove it. The mechanism gate in a Claude cost-reduction search requires the effect you predicted to appear in the measurements. You claimed the edit removes duplicate lookups, so your runs must show fewer tool calls. Compare the tool call counts before and after the change. If they dropped as predicted, the mechanism gate passes, and the edit still needs to clear the quality band and cost margin gates. If they stayed the same, the edit fails this gate regardless of the savings.